**Which npm package holds the SDK after the rename**

A TypeScript or JavaScript project that still pulls in the SDK as `@anthropic-ai/claude-code` is using the package name from before the Claude Code SDK became the Claude Agent SDK. The scope `@anthropic-ai` stayed the same, while the part after the slash changed from `claude-code` to `claude-agent-sdk`. The full name to depend on now is therefore `@anthropic-ai/claude-agent-sdk`.

| Old TS/JS package | New TS/JS package |
| :- | :- |
| `@anthropic-ai/claude-code` | `@anthropic-ai/claude-agent-sdk` |